**`sudo apt remove gnome-keyring` on KDE Plasma**

`sudo apt remove gnome-keyring` is the fix for Claude Desktop on Linux (beta) when a KDE Plasma system also has GNOME Keyring installed. Plasma comes with its own keyring, KDE Wallet, and the two conflict. Claude Desktop can then show "Your sign-in won't be saved on this device" even though KDE Wallet works. Remove the extra keyring and restart the computer afterward.

```bash
sudo apt remove gnome-keyring
```